**Comparing the manual and programmatic MCP tunnel proxy configs**

Switching between install paths barely changes the proxy settings for a Claude Platform MCP tunnel (research preview) on Docker Compose. Both reference configs listen on `:8080`, log at `info`, name the tunnel domain, point at the server certificate and key under `/data`, and define routes. This is the manual `config/mcp-proxy.yaml`:

```yaml
listen_addr: ":8080"
log_level: info
tunnel_domain: ${TUNNEL_DOMAIN}
tls:
  cert_file: /data/tls.crt
  key_file: /data/tls.key
routes:
  echo: http://hello-mcp:9000
```

The programmatic-access example carries one additional setting, `shutdown_timeout: 30s`.